**My code assumes that every progress update from Claude is followed by a tool call. Safe assumption?**

Not always. Normally a progress update, the brief note that Claude writes for the person watching an agent, sits in its own thinking block directly before the tool call that it introduces. The exception is an interrupted response. If a response from a supported model such as Claude Opus 5.5 is cut off, its last block can be a progress update stating that it was cut off, with nothing after it.

Write your handler so that an update in the final position doesn't break it. The text is visible on the Messages API when `thinking.display` is `"updates"` and you send the `thinking-display-updates-2026-08-18` beta. Anthropic's Progress updates reference explains how to continue after a response stops early.